Mei keeps architectural drawings in S3 and sends follow-up questions to a run that is already open. One question went through successfully, but she later learned the working environment had not started. Should her retry logic send it again?

It should not, according to the beta Bedrock API in the Claude Platform docs. Her question went through Send Events:

```
POST /anthropic/v1/sessions/{session_id}/events
```

Because her session has an S3 resource, either `s3_mount` or `s3_object`, the request does not wait for the session's sandbox, and it still succeeds if the sandbox does not start. Messages the session accepted are kept in that case, so Mei leaves them alone. A successful response in such a session does not prove the sandbox started; `session.error` events report problems such as a failed mount or copy.